On a network where outbound calls pass through a proxy such as `http://my.test.proxy.example.com`, a Python client for the Claude API has to be told about that proxy. In the Anthropic Python SDK the setting lives on the HTTP client, which is then given to the `Anthropic` constructor:

```python
from anthropic import Anthropic, DefaultHttpxClient

proxied = DefaultHttpxClient(proxy="http://my.test.proxy.example.com")
client = Anthropic(http_client=proxied)
```

Clients from the `httpx` package are never acceptable in that slot. The class to use is `DefaultHttpxClient`, which, unlike a raw `httpx2.Client`, preserves the default timeouts and connection limits.